Whether a moral rights waiver can be enforced, whether work-for-hire applies, whether an implied assignment covers a gap and how broad a license grant can be are all affected by jurisdiction, according to Anthropic's ip-legal plugin. For that reason Claude takes the jurisdiction footprint from the plugin's practice profile, its CLAUDE.md file, when reviewing IP clauses. The profile also names the approvers of deviations by severity and holds the work-product header placed on outputs. The skill that draws on these three items is ip-clause-review.